# Decision guide: will a component key in plugin.json add or replace?

A Claude Code plugin keeps each kind of component in a default location, and a key in its manifest, `.claude-plugin/plugin.json`, can point elsewhere. Some keys supplement the default and others take its place, so check which behavior applies first. In every case a path is a string relative to the plugin root, such as `"./custom/commands"`.

| Key | Accepts | Effect on the default |
| :- | :- | :- |
| `skills` | Path or array of paths to directories | Adds to the `skills/` scan |
| `hooks` | `.json` file, inline object, or array of either | Loaded together with `hooks/hooks.json` |
| `mcpServers` | `.json` file, `.mcpb` or `.dxt` bundle, inline object, or array | Loaded together with `.mcp.json` |
| `lspServers` | `.json` file, inline object, or array of either | Loaded together with `.lsp.json` |
| `commands` | Flat `.md` files, directories of them, or an object map | Replaces the `commands/` scan |
| `agents` | Agent `.md` files only, no directories | Replaces the `agents/` scan |
| `outputStyles` | Output style files or directories | Replaces the `output-styles/` scan |
| `workflows` | Workflow `.js` files or directories | Replaces the `workflows/` scan |

**Adding skills.** Each `skills` path is either a directory of `<name>/SKILL.md` folders or one folder holding `SKILL.md` directly. The value `"."` names the plugin root.

**Setting a replacing key.** The default folder is no longer scanned, so list everything that should load. Both `outputStyles` and `workflows` take one path or an array of paths. The `commands` object map pairs each command name with a `source` or a `content`.

**Defining servers inline.** MCP and LSP server configs are keyed by name. When an MCP server name is declared again later, the later declaration replaces the earlier one.